A ski-resort messaging product has two competing resorts as clients on Amazon Bedrock, and both want retained Claude conversations in storage they control. The developer knows this setup from Claude Platform, where he would use a workspace with Enterprise Frontier Safeguards (EFS) switched on, and he is looking for the matching unit.

On Amazon Bedrock, the end customer's project fills that role. Each resort is isolated in its own Bedrock project in the platform's AWS account, linked to a user profile that identifies the resort to Anthropic. EFS is on for each project and off for the account. Enrollment happens per project:

```bash
aws bedrock put-trusted-access-program-project-enrollment \
  --program-identifier anthropic-efs \
  --project-identifier "$PROJECT_ID" \
  --opt-in enabled \
  --region us-east-1
```

Every EFS request names both the project and its linked profile. A request that names no project can be served without EFS and with no error.